**Q: I've heard that once my calendar and chat are hooked up to Claude Cowork, Claude Fable 5 will look there without being told. Is that so, and what should I connect first?**

That matches what Anthropic says. It describes Claude Fable 5 as good at deciding when a tool is worth using: with your tools connected, the model notices when the answer is in your calendar or a chat thread and goes to get it, instead of waiting to be pointed there.

Anthropic recommends starting with the tools you use daily, such as email, calendar, documents or your team's chat. Each connection widens what Claude can do without you copying things in.